Kenji has paid for a commercial bar prep course with its own day-by-day calendar, and he is tempted to follow a second complete schedule on top of it for extra safety. The study-plan skill in the law-student plugin of Anthropic's claude-for-legal repository advises against that. It says its plan can supplement a commercial course, but the student should not run two full curricula against each other and should use one as primary. Its reason is that a full parallel curriculum burns the student out.

When a student's profile names such a course, the skill has Claude ask for one choice and record it in `study-plan.yaml`:

```yaml
prep_course_mode: supplement | replace
```

With supplement, Kenji's course stays primary and the plan adds only weak-subject drilling and targeted practice. With replace, he drops the course calendar and the skill builds the whole plan.